**Python: replace the instructions on a Claude Tag Bundle?**

*I have the `capp_` ID. What's the call?*

Use `bundles.update` with the Bundle's ID and the new `instructions`. A Bundle is a named set of access that Claude uses in Slack, and this call belongs to the Claude Tag API, a beta for Claude Enterprise organizations only. The Enterprise Admin API key in `ANTHROPIC_API_KEY` needs the `write:claude_tag` scope.

```python
client = anthropic.Anthropic()

bundle = client.beta.organization.claude_tag.bundles.update(
    "capp_011CZkZjLP1cWxj5EtMmdgbq",
    instructions="Look for an open issue before you file one.",
)

print(bundle.instructions)
```

What you send replaces the existing instructions, and it must follow the rules for Bundle instructions. The call returns the Bundle, so `bundle.instructions` shows the text now stored.